Before adding cloud deployments, the maintainer of a trivia-night question writer on `claude-opus-5` asks whether two optional headers can differ between a refused request and its discounted retry.

The retry uses fallback credit (beta, `fallback-credit-2026-07-01`), where betas normally have to match across both requests for the `fallback_credit_token` to redeem. These two have platform-specific rules.

`fast-mode-2026-02-01` is exempt from matching on the Claude API, so the retry may keep or drop it there. On Claude Models on Google Cloud (Google managed), the retry must leave it out. In the body, `speed: "fast"` can be removed but not added, and it can stay only where the fallback model has fast mode.

`thinking-binding-controls-2026-08-01` is exempt everywhere except Claude Models on Google Cloud (Google managed) and Amazon Bedrock. On those two platforms, the retry sends it only if the refused request did, and must not drop it.